**The WebFetch domain safety check in Claude Code**

The WebFetch domain safety check is a requirement that a URL must pass in Claude Code in addition to your permission rules. An allow rule such as `WebFetch(domain:example.com)` approves the domain, but it doesn't exempt the URL from this check, so a fetch from an allowed domain can still fail. The check applies unless you turn it off with the `skipWebFetchPreflight` setting.